**I thought ant auth login always wins. Does it?**

*My understanding was that once I run `ant auth login`, the `ant` CLI uses that login for Claude Platform no matter what else is set in my shell. A coworker says leftover settings can get in the way. Who's right?*

Your coworker is right. An environment variable can override the credentials you set up with `ant auth login`, so a completed login doesn't settle which credentials are in use. To find out whether that is happening, run:

```bash
ant auth status
```

The command warns you when an environment variable is taking priority over your login. It also confirms which organization and workspace you are logged in to.